# Briefing: Running the Zoom Transcription Bot in Docker

**Subject.** The partner-built Zoom plugin in anthropics/knowledge-work-plugins contains a guide to a Linux transcription bot, a headless program built on the Zoom Meeting SDK for Linux. Although it runs headless, the bot shows up in the meeting as a visible participant. The guide names Real-time Media Streams (RTMS) as the option for bots that should be invisible.

**Settings to supply.** The bot is configured through environment variables in a `.env` file. ZOOM_CLIENT_ID and ZOOM_CLIENT_SECRET carry the Zoom SDK credentials. ZOOM_MEETING_NUMBER and ZOOM_MEETING_PASSWORD identify the meeting. ASSEMBLYAI_API_KEY is the key for the transcription service. Three variables describe the bot itself: BOT_NAME, BOT_JOIN_RETRY_ATTEMPTS and BOT_JOIN_RETRY_INTERVAL_MS.

**Audio in the container.** The guide says to set up PulseAudio for audio access in Docker and headless environments. Its `setup-pulseaudio.sh` script starts the daemon and creates a virtual speaker and a virtual microphone:

```bash
pulseaudio --start --exit-idle-time=-1
pactl load-module module-null-sink sink_name=virtual_speaker
pactl load-module module-null-sink sink_name=virtual_mic
```

**A known failure.** In Docker, the audio subscription can succeed while no audio callbacks ever arrive. The guide's remedy is a file at `~/.config/zoomus.conf` with a `[General]` section that sets `system.audio.type=default`. The example Dockerfile, based on `ubuntu:22.04`, writes that file at build time:

```dockerfile
RUN mkdir -p ~/.config && \
    echo "[General]\nsystem.audio.type=default" > ~/.config/zoomus.conf
```